**`ANTHROPIC_DEFAULT_MODEL` in Claude Code**

`ANTHROPIC_DEFAULT_MODEL` is an environment variable added in Claude Code 2.1.236. It sets the model that new sessions start on. A model picked with the `/model` command still overrides the variable, and that pick persists across restarts. The changelog names this as the difference from another variable, `ANTHROPIC_MODEL`, which does not behave that way.